The `.github/workflows/workflow-hardening.yml` check in anthropics/claude-agent-sdk-typescript tests the network allow list, `.github/egress-firewall.yaml`, which names hosts that jobs calling Claude may reach. According to the repository's CLAUDE.md, the check fails in four cases: the allow list is missing, it is empty, it is not set to `mode: enforce`, or it names a host with `*`.